**Scenario: the task really needs a terminal (TypeScript)**

A team wants Claude to step through a command-line installer, using the beta computer toolset in Anthropic's TypeScript SDK. The usual advice is to leave terminals, run dialogs, and launchers off the desktop. While one holds keyboard focus, `type`, `key`, and `hold_key` execute whatever Claude types, and a click can launch a program. This task is the exception, and it brings two obligations.

**First, a person approves both keystrokes and clicks.** The approval callable, `confirm`, checks the tool name in `ctx.member` against a merged set. `MyDesktop` is the team's driver class; `askUser()` and `shown()` are its prompt and formatting helpers.

```typescript
import type { BetaComputerConfirmContext } from "@anthropic-ai/sdk/helpers/beta/toolsets";

const KEYBOARD = ["type", "key", "hold_key"];
const CLICKS = [
  "left_click", "right_click", "middle_click", "double_click",
  "triple_click", "left_click_drag", "left_mouse_down", "left_mouse_up"
];
const ASK_FIRST = new Set([...KEYBOARD, ...CLICKS]);

async function confirm(ctx: BetaComputerConfirmContext): Promise<boolean> {
  if (!ASK_FIRST.has(ctx.member)) {
    return true;
  }
  return askUser(`Allow the "${ctx.member}" tool with this input?\n${shown(ctx.input)}`);
}

const desktop = new MyDesktop(display, { confirm });
```

Python expresses the same union as `KEYBOARD | CLICKS`. Tools outside the set, and tools added afterward, still pass without a prompt.

**Second, a command reaches no further than the installer requires.** Every session gets its own container or VM with minimal privileges. It holds no credentials, mounts nothing from the host, and has only the applications the job calls for. The process that calls the Claude API stays outside it. This isolation applies to any desktop other than a throwaway machine, with or without a terminal.